**Placing instrument settings in an ASM record**

A detection wavelength, a temperature setting, a volume setting and a flow rate setting appear in the Allotrope Simple Model (ASM) as `detector wavelength setting`, `compartment temperature`, `sample volume setting` and `flow rate`. Along with `device type` and `device identifier`, they must not be flattened onto the measurement, as this record wrongly does with `device identifier`:

```json
{
  "measurement identifier": "TEST_001",
  "device identifier": "Pod1",
  "technique": "Custom",
  "volume": {"value": 26, "unit": "μL"}
}
```

The Bio-Research plugin's instrument-data-to-allotrope field classification guide puts them in the `device control document` array inside `device control aggregate document`.